Hana leads platform engineering at a logistics firm. She is glad that Claude Code's sandbox hides folders like `~/.ssh` and `~/.aws`, but she worries that a developer annoyed by a blocked file will just switch off filesystem isolation in a personal settings file.

She can prevent that by setting `sandbox.credentials.preset` to `"standard"` in managed settings, the configuration her organization deploys:

```json
{
  "sandbox": {
    "credentials": {
      "preset": "standard"
    }
  }
}
```

`"standard"` is already the default value, but declaring it in managed settings adds a lock: from then on, only managed settings can turn on `filesystem.disabled`, the key that disables filesystem isolation. The preset requires Claude Code v2.1.341 or later. Hana should also know that `filesystem.allowRead` can reopen a hidden location, and that some Claude Desktop sessions leave the locations readable despite `"standard"`.